**End-of-trial memo: what our Inference hooks results cover**

*An illustrative memo from an administrator in a Claude Enterprise organization.*

For the trial we set **Inspect** to **Only selected roles**, so that Inference hooks sent only some members' requests to our AI security server for an allow or deny verdict. We chose two custom roles in the initial dialog box and added a third later in the role selector under **Inspect**. The Activity Feed records both the change to **Inspect** and the edits to the inspected roles.

**Traffic the trial did not see**

- My own prompts. I hold a selected role, but I am set to **Owner**. Only members set to **Custom roles** with a selected role are inspected, so members set to **User** or **Primary owner** were skipped as well.
- A custom role with **Capability access** of **All capabilities**. Like a role with **All generally available**, it counts only if selected, and we hadn't selected it.
- Requests made with API keys and Claude Tag conversations in Slack. This mode doesn't inspect requests that have no member behind them.

Had no **Custom roles** member held a selected role, the trial would have inspected nobody.

**Before we widen coverage**

More people will meet denials, so we will fill in **Custom blocked prompt message** (500 characters at most) with where to request an exception. A user whose request or file is denied sees the server's `deny_reason` when present, a blank line, and then that text. Today they get the built-in default about contacting administrators. We decided against switching the appended text off.

**Widening**

Turning **Limit by role** off and confirming ends **Only selected roles** and removes any excluded roles. Exclusion edits that we make later will appear in the Activity Feed as `rbac_role_permission_added` and `rbac_role_permission_removed`.